**Q: Can I use a newer Claude web search version but stop it from running code over the results?**

Yes. The behavior you describe is dynamic filtering: with `web_search_20260209` and later versions, Claude can write and run code that trims search results before they enter the context window. It is available with Claude 4.6 and later models and Claude Mythos Preview.

To disable it, set this property on the web search tool in your Messages API request's `tools`:

```json
"allowed_callers": ["direct"]
```

The setting applies to `web_search_20260209` and later versions such as `web_search_20260318`. It also relates to data handling, because dynamic filtering is the reason those versions are, by default, ineligible for Legacy ZDR (zero data retention), EFS ZDR, and HIPAA readiness.